`MessageCreateParams` is the argument type of `createStreaming` in the Anthropic Java SDK, and it is assembled with a builder. This example selects the model `claude-opus-5-6`, passes `64000L` (a `long` literal) to `maxTokens`, adds one user message with `addUserMessage`, and ends with `build()`. The resulting object is then handed to `client.messages().createStreaming(params)`.

```java
MessageCreateParams params = MessageCreateParams.builder()
    .model("claude-opus-5-6")
    .maxTokens(64000L)
    .addUserMessage("Write a haiku")
    .build();
```